**Questions about periods, history and cash in the report-builder skill**

These answers concern the report-builder skill in Anthropic's Small Business plugin, which builds reports from whichever accounting ledger a business has connected.

*What does "last quarter" mean for an MYOB business?*
It means a quarter of the business financial year, and "FYTD" (financial year to date) is read the same way. Calendar periods apply only when the owner says calendar. The skill tells Claude to work out the financial-year dates a single time and use them for the whole run.

*Where does Xero's year end come from?*
The organisation record holds the base currency and the financial year, and periods resolve against that year end. Figures by period then come from `get_profit_and_loss`, with `get_aged_receivables` for receivables aging (constrained as in QuickBooks) and `get_bills` for payables.

*And in Zoho Books?*
`get_organization` supplies `fiscal_year_start_month`, along with `country_code` and `currency_code`.

*How far back can an MYOB report go?*
It covers the current financial year and the prior two. If an owner asks for four years, the report says that the comparison is not available and does not return a short series that appears complete.

*Do these ledgers show cash on hand?*
MYOB does not. It has no bank or cash balances, and accounts receivable must not be substituted for them. Zoho Books does, through `current_balance` on each active account in `list_bank_accounts`, but it has no feed of bank transactions. Each account carries only its balance and an `uncategorized_transactions` count.

*Can an MYOB report list customer contact details?*
No. MYOB provides customer names and balances only, and the report should state that limit.